# Before and after: editing interface copy in a Claude Managed Agents product

A data-cleaning tool runs its jobs on Claude Managed Agents (beta). Its first draft of interface text had four problems under Anthropic's branding guidelines for partners. Each one is shown with its fix.

**The engine dropdown.**
Before: "Claude Code Agent". After: "Claude Agent".
The draft name is not allowed, and neither is "Claude Code" alone. "Claude Agent" is permitted, and for a dropdown menu it is the preferred label.

**The sidebar menu.**
Before: a menu titled "Tools" with an entry reading "Claude". After: the menu is retitled "Agents", and the entry still reads "Claude".
The bare name is allowed inside a menu that is already labeled "Agents". The team could instead have kept the "Tools" title and changed the entry to "Claude Agent".

**The shared-workspace feature.**
Before: "Claude Cowork Agent". After: "Team Cleanup".
A writer chose the draft name because colleagues work together in this view. Both "Claude Cowork" and "Claude Cowork Agent" are on the disallowed list, whatever the feature does, so the view received a name of the tool's own.

**The loading screen.**
Before: ASCII art, meaning a picture drawn with text characters, carrying Claude Code branding. After: the tool's own logo.
The rules reach past wording to appearance. Claude Code-branded ASCII art is not allowed, and neither are visual elements that mimic Claude Code.